**I've got a big feature touching the database, the API and the front end. How should I brief Claude Code on something that size?**

Anthropic recommends two habits for this. One is to let Claude explore and understand the code before it makes changes, with a prompt such as:

```text
analyze the database schema
```

The other is to break the complex task into step-by-step instructions. For a user profile feature, the numbered prompt could read:

```text
1. create a new database table for user profiles
2. create an API endpoint to get and update user profiles
3. build a webpage that allows users to see and edit their information
```